Rosa owns a small bakery and already uses Claude. She wants to order printed items for her shop and wonders whether a printing company has something she can connect to Claude.

VistaPrint has a plugin in the Claude marketplace. Its page is at claude.com/marketplace/plugins/vistaprint, and it carries the tagline "Create custom printed products." That tagline matches what Rosa is after, since VistaPrint describes its own purpose as helping small businesses turn ideas into custom printed products.

To get it, Rosa goes to that marketplace page and selects the button labeled "Add to Claude." The button opens in a new tab.